**Troubleshooting: Claude can't use an MCP server behind an MCP tunnel**

These checks apply to MCP tunnels on Claude Platform, the research preview feature that links a workspace to private Model Context Protocol (MCP) servers.

**The tunnel is missing from the Console dropdown.** In a Claude Managed Agents session created at `platform.claude.com/sessions`, choose **Create new agent**, then click **MCP server** under **MCP servers**. The tunnels at the top of that dropdown, above the public connector catalog, are those in the session's workspace with one or more active certificates. Check both the workspace and the certificate. After selecting the tunnel, fill in **Subdomain** and **Path** and compare the **Resolves to** URL with what you expect.

**The token that set up the tunnel doesn't work for Messages API calls.** Look at its scope. `workspace:manage_tunnels` does not open the Messages API. A Workload Identity Federation token needs `workspace:inference` or `workspace:developer` for that.

**The request uses the wrong workspace.** Messages API calls must be made in the workspace where the tunnel was created. Besides the federation token above, that workspace's CLI sign-in token or a Developer API key scoped to it will work. A Developer API key scoped to the organization is accepted when the `anthropic-workspace-id` header is set to the tunnel's workspace.

**Traffic reaches the server, which asks for credentials.** The tunnel transports encrypted traffic and never authenticates to the upstream server, on either Managed Agents or the Messages API. Supply OAuth or a bearer token separately. In the Messages API, the MCP connector's `authorization_token` option in `mcp_servers` does this.

**The tunnel isn't listed in claude.ai.** This is expected, since tunnels made through the Claude Console are not available as connectors there.